A runbook for a theater chain's showtime assistant ends at "key added to Claude," and the developer finishing it has to write the part that makes one particular workspace start using the company's AWS KMS key.

On Claude Platform on AWS, a customer-managed encryption key (CMEK) is attached workspace by workspace, on the Claude Console's Data retention page. The missing steps are:

1. Pick the workspace in the dropdown menu at the top of the page.
2. Select the key under **Encryption key** and click **Save**.
3. Tick the checkbox confirming that you have read the CMEK documentation, then click **Confirm**.

The expected result is the message **Workspace settings updated.** The runbook should warn that the attachment is permanent, with no removing or replacing the key, and that it turns on Access Transparency, which can't be turned off.